A software developer at a biotech startup wants scientists to click on a raw reading and see every result computed from it, and also click on a result and land on the reading behind it. His converted files currently give most items no label at all.

The field classification guide in the instrument-data-to-allotrope skill, from the Bio-Research plugin in anthropics/knowledge-work-plugins, says to assign unique IDs in Allotrope Simple Model (ASM) output to four kinds of item: measurements, peaks, regions and calculated values. The IDs should follow a consistent naming pattern, and the guide's example is `INSTRUMENT_TYPE_TEST_ID_N`.

With those IDs in place, a calculated value can name its input in a `data-source-identifier` field. The guide calls the result bidirectional traversal: one can trace from a calculated value to its raw data, or start from raw data and find all values derived from it.